**I'm new to rolling out Agent Skills for Claude in a company. People keep saying to "bundle by role." What would that actually look like?**

A role-based bundle is a group of Skills chosen for one organizational role. Three examples show the pattern:

- A **sales team** bundle covers CRM operations, pipeline reporting, and proposal generation.
- An **engineering** bundle covers code review, deployment workflows, and incident response.
- A **finance** bundle covers report generation, data validation, and audit preparation.

The test for including a Skill is whether it is relevant to that role's daily workflows. Under this split, a salesperson's active set contains proposal generation and leaves out incident response, which belongs to engineering.